**Ask the platform desk: "We never set `effort`. Is that a cost problem?"**

*A reader writes:* Our Claude API assistant shipped with a model ID and nothing else tuned. The request has no `thinking` parameter and no `effort` parameter. Finance wants a cost estimate from me, and I assumed that unset means nothing extra to pay.

*The desk replies:* Unset means the model's default applies, and that default belongs in your estimate for two reasons. First, a default that runs thinking produces output tokens, which form a line item you will not see by reading the request. Second, default effort is not the same for every model. Swap the model while `effort` stays unset and the application can run one level higher or one level lower than before.

Please do not take the default from me or from memory. Query the live Models API or read current documentation to learn whether your model accepts `effort`, which levels it offers, and what happens when `thinking` and `effort` are both omitted. Those answers change across releases.

Your estimate should state the model and the effort level actually in effect. Beside them, say whether either choice was ever swept against an eval, that is, varied and scored on your own test cases. From your description neither was, and the report should say so.

One more entry belongs there. See whether your model trails the current one in its tier by a generation or two, and flag it if so, because moving up is itself a cost lever. Look up the newer model's defaults too, since that move is exactly the kind of model change that can shift an unset `effort`.